A search for tools to connect to Claude need not end with Anthropic's examples. The example remote MCP servers, third-party services that give remote access to tools through the MCP protocol and are designed to work with the Claude API, cover only part of what exists. The usual caution still holds for a wider search: connect only to trusted remote MCP servers, after checking their security practices and terms. Hundreds of further MCP servers are findable on GitHub, at https://github.com/modelcontextprotocol/servers.